**Receiving images from MCP tools in Java**

A tool result from MCP (Model Context Protocol) can contain images as well as text since Anthropic Java SDK 3.25.0, released 2026-12-18. This affects existing code: each item in the content of an `mcp_tool_result` is now either a text block or an image block in the beta types, so a type check per item is needed wherever text was assumed. Requests replace older MCP beta headers with `mcp-client-2026-11-21`.